**Q: How do I let Claude's code call one of my tools? And should I just switch it on for all of them?**

Add the `allowed_callers` field to the definition of each tool that should be callable from code execution. That field is how a tool opts in to Programmatic Tool Calling (PTC), the Claude API feature in which Claude writes code that invokes tools inside the code execution environment. The Claude Cookbook tutorial of November 24, 2025, which uses the beta messages API, sets it like this in Python, where `tool` is one tool definition:

```python
tool["allowed_callers"] = ["code_execution_20250825"]
```

Don't switch it on without checking each tool first. Opt in only the tools that are safe for programmatic or repeated execution, and leave the field off the rest.